**Decision Guide: Choosing and Posting an Outcome with `review-pr-ci`**

In the anthropics/claude-cookbooks repository, `.claude/commands/review-pr-ci.md` is a slash command meant for CI/automated use. It reviews the pull request whose number arrives as `$ARGUMENTS` and posts the result to GitHub. Once the code review findings are in, Claude has to select one of three outcomes.

**Does the change contain critical issues that must be fixed before merging?** The outcome is REQUEST_CHANGES, and the flag is `--request-changes`.

**Are there only suggestions or minor issues that don't block merging?** The outcome is COMMENT, and the flag is `--comment`.

**Does the code look good, with no significant issues found?** The outcome is APPROVE, and the flag is `--approve`.

The chosen flag goes at the end of the `gh pr review` command that publishes the review. The command file writes the pattern this way, where the vertical bars separate alternatives and one of the three flags is used:

```
gh pr review $ARGUMENTS --body "YOUR_REVIEW_BODY" --approve|--request-changes|--comment
```

`YOUR_REVIEW_BODY` is a placeholder for the written review text.

One more decision follows the post: whether to run it again. The `review-pr-ci` command answers no. It states that `gh pr review` produces no output on success, so a silent result means that the review was posted. Its instruction to Claude reads: "Only run this command once - do not retry if there is no output, as that indicates success."